**Q: I'm new to this and won't have Excel open. I just want a finished spreadsheet file from the lbo-model skill. How does Claude produce it?**

For a standalone .xlsx file with no live Excel session, the lbo-model skill (a leveraged buyout modeling skill in Anthropic's anthropics/financial-services repository) tells Claude to use Python with openpyxl. Claude writes formula strings into the cells, for example:

```python
ws["D20"] = "=B5*B6"
```

Then it runs `recalc.py` before delivering the file. That recalculation step belongs to the standalone path. When Claude is running inside Excel with Office JS instead, the skill says no separate recalc is needed, since Excel handles calculation natively.